A startup engineer has a working container image for her Zoom bot. She now wants it to use the host machine's audio and network, and to read meeting settings from a file she can edit outside the image. The Docker Compose file in the Zoom plugin's Meeting SDK Linux reference (anthropics/knowledge-work-plugins) describes that arrangement as a service called `meeting-bot`:

```yaml
version: '3.8'
services:
  meeting-bot:
    build: .
    environment:
      - PULSE_SERVER=unix:/run/user/1000/pulse/native
    volumes:
      - ./config.txt:/app/demo/bin/config.txt
      - /run/user/1000/pulse:/run/user/1000/pulse
    network_mode: host
```

The `PULSE_SERVER` variable is set to `unix:/run/user/1000/pulse/native`, a path inside the host's `/run/user/1000/pulse` directory, which is mounted at the same location in the container. The local `./config.txt` is mounted to `/app/demo/bin/config.txt`, the folder that holds the `meetingSDKDemo` executable. The service uses `network_mode: host`, and the file declares version '3.8'.